A `compaction` block from threshold compaction (beta, `compact_20260112` edit) in the Claude API does not cut off an async tool call that is still running, as long as you keep the original messages before the block. The call accepts its later results as usual, whether or not the block contains a summary, and Claude still receives the call along with its latest result. When the block does have a summary, only that call and that result, out of all the kept messages, count toward input tokens.